One model gained under a point and another lost several when the room per turn grew from 64,000 to 128,000 tokens in Anthropic's repository-task runs. Claude Fable 5.2 moved from 77.4% to 78.2% of tasks solved, while Claude Opus 5.5 slipped from 75.6% to 68.9%. Every value comes from one run only. No Opus 5.5 attempt was cut short at 64,000 or at 128,000 tokens, so its lower second result is not an effect of the output cap.